**Getting support conversations into Claude**

When customer support history is kept in Intercom, Claude needs access to that tool before it can look for themes in, say, the last 90 days of conversations. Access to tools that hold support and feedback data comes through connectors in the Claude app. The setup step that has to happen first is enabling the Intercom connector, which a user locates under Settings > Connectors.